A graduate student in a genetics lab keeps her team's data and pipelines on Latch, and she wonders whether there is a way to reach that work from Claude, where she already drafts her notes. A colleague suggests looking in the Claude marketplace.

What she needs is LatchBio, a listing in the plugins section of the Claude marketplace. Its one-line description reads "Analyze data and launch bioinformatics workflows." The listing provides the Latch MCP, which is the piece that connects Latch to Claude.

To find it, she goes to claude.com/marketplace/plugins/latchbio. The page has an "Add to Claude" link, which opens in a new tab. LatchBio is the name of the listing, and the Latch MCP is the connection it supplies.